**Fixing a wrong owner or date after a call write-up**

Suppose someone who was on a call sees that an action item in the posted notes names the wrong owner. That person replies under the notes in ordinary words, and both the filed ticket and the published notes page get changed accordingly. Any participant in the thread can do this, for dates as well as owners. Steering by thread reply is how Claude Tag's output from a call transcript gets adjusted.